Answer quality held steady when `claude-sonnet-4-5` received its prompt from a cache: replies about the Bennets, Netherfield Park and the themes of Pride and Prejudice were described as maintaining the same level of quality across the conversation. Those three replies came on turns 2 to 4, after the first turn had set up the cache. The observation was reported on August 14, 2024 in the Claude Cookbook tutorial "Prompt caching through the Claude API".